**Q: I came across something called Radix Underwriting while browsing plugins for Claude. What is it, exactly?**

A: Radix Underwriting is a plugin listed in the Claude marketplace. Its listing describes it as "Skills for the Radix Underwriting MCP server, with the server connection bundled." MCP stands for Model Context Protocol, the standard through which Claude connects to outside services. The plugin therefore packages two things together: a set of skills written for the Radix Underwriting server, and the connection to that server. The skills work on Radix deals, handling jobs such as creating a deal from property documents, benchmarking operating expenses, forecasting occupancy and comparing rent rolls. The listing has an "Add to Claude" button.